**Briefing: Anthropic's guide "Deploying Claude across your organization"**

*Subject.* The guide explains how to roll out Claude Cowork across a business function. Claude Cowork is the Anthropic product that brings agent capability to the desktop for people outside engineering. The guide covers three things: where to start, how to structure a pilot, and best practices for scaling what works.

*Intended reader.* Anthropic wrote the guide for someone who leads a team that does not write code. Its foreword opens with the line "You lead a team that doesn't write code" and then lists what such a team produces: contracts, decks, financial models, pipeline reviews, regulatory filings and executive reports.

*Origin of the examples.* The cases come from two groups. One is Anthropic itself, represented by its finance, legal, sales and product teams. The other is customers that run Claude Cowork in production, among them Thomson Reuters, Zapier and Jamf.

*How far the examples carry.* The guide separates use cases from patterns. It acknowledges that the use cases are specific to Anthropic and other enterprises, and it says that the best practices and patterns are not specific to those companies. The authors express the hope that readers will find the lessons applicable to their own workflows.

*Customization.* The foreword names three means of extending Claude: plugins, skills and commands. With these, according to Anthropic, Claude becomes "even more customizable and capable."